A Claude API request that leaves effort unset gets `high` on Claude Opus 4.5 but `medium` on Claude Opus 5.6, so migrating from the first to the second changes the default. The `medium` value is also the default for Claude Sonnet 5.6 and Claude Haiku 5.5, while Claude Fable 5.2 starts from `high`. This per-model value is called default effort: the effort parameter's default on the Claude API.